Saying that an application "runs Claude on Bedrock" does not settle which models accept a thinking token budget, because there are two variants. If the application needs the budget on Claude Opus 4.5 (available), or on Claude Opus 4.6 or Claude Sonnet 4.6 (both deprecated), only Amazon Bedrock (bedrock-runtime) lists those models. Claude Haiku 4.5 is available on either variant and is the only entry for plain Amazon Bedrock. These statuses describe extended thinking, the legacy Messages API setting `thinking.type: "enabled"` with `budget_tokens`.